One team's Managed Agents session starts with a memory store attached, while another team's matching request is turned down at creation, and both are on Claude Platform on AWS. The thing to compare is where each session runs. A cloud environment supports attaching memory stores just as it normally does. A self-hosted environment is the single case on this AWS-billed, Anthropic-operated service where the attachment is not allowed, and session create is the step that enforces it.